**Q: Which models work with Linked billing?**

Linked billing, the Claude API beta that lets customers pay for Claude usage in your product through their own Claude organization, supports these model IDs, grouped by family:

- **Fable:** `claude-fable-5-2`, `claude-fable-5-1`, `claude-fable-5`
- **Mythos:** `claude-mythos-5-2`, `claude-mythos-5-1`, `claude-mythos-5`, `claude-mythos-preview`
- **Opus:** `claude-opus-5-6`, `claude-opus-5-5`, `claude-opus-5`, `claude-opus-4-8`, `claude-opus-4-7`, `claude-opus-4-6`, `claude-opus-4-5-20251101`
- **Sonnet:** `claude-sonnet-5-6`, `claude-sonnet-5-5`, `claude-sonnet-5`, `claude-sonnet-4-6`
- **Haiku:** `claude-haiku-5-5`, `claude-haiku-4-5-20251001`

Two of those IDs carry a date suffix, `claude-haiku-4-5-20251001` and `claude-opus-4-5-20251101`, so copy them exactly. Check the model your product calls against this list before you plan to bill customers for it.